**Q: My signup form's button just says "Submit". I suspect the ux-copy skill in Anthropic's Design plugin would prefer something else. Correct?**

Correct, and the skill uses that very word as its example of what to avoid: it recommends "Create account" over "Submit" because a call to action (CTA) should be specific.

The ux-copy skill gives three rules for CTAs. The label should start with a verb, as in "Start free trial", "Save changes" or "Download report". It should be specific about the action. It should also match the outcome, so that what happens after the click is what the label said would happen. The skill is part of the Design plugin in Anthropic's GitHub repository anthropics/knowledge-work-plugins.